Mateo is a solo developer making a Model Context Protocol (MCP) server for hobby photographers. Each user will open an AI application, connect to his server and approve access to their own albums. After reading about add-on authorization mechanisms for MCP, he worries that he has to adopt one before launch.

He can skip them. Standard interactive user authorization needs no extension, because the core MCP specification covers it with its OAuth 2.0-based authorization framework, in which a user grants an MCP client permission to access a server on their behalf. The two authorization extensions serve other scenarios: OAuth Client Credentials is for machine-to-machine access with no user present, and Enterprise-Managed Authorization is for employees going through an organization's identity provider. Mateo's photographers approve access themselves, so he implements the core specification alone.